A wedding florist making a promotional video knows she wants it to feel warm and unhurried, but she cannot name the cuts that would get it there. Loose direction of that kind is common, since a lot of video editing comes down to taste. Descript, whose editing agent Underlord offers Claude Sonnet 4.5 and Claude Opus 4.6 as of its January 2026 update, has commented on this problem. Aleks Mistratov, Descript's Head of AI Product, said: "We've found that Claude models do a better job converting very vague and high-level descriptions of taste into concrete edits that are holistically aligned with the user's intent." The result, in his words, is "more polished final videos with less required direction from the user." This is Descript's own finding about Claude models as a group.